**Going to Core Maintainer review without a conformance test**

A Model Context Protocol (MCP) Specification Enhancement Proposal (SEP) can go before the Core Maintainers while the conformance repository still has nothing tagged with its number. Having that piece done ahead of review is welcomed, and it remains optional at that stage. It stops being optional at `final` status, which a Standards Track SEP that adds or changes observable protocol behavior cannot reach without it. The optional-early, mandatory-later piece is the SEP's conformance scenario.